**Q: Our Claude plugin marketplace is connected to GitHub. After I change a plugin in the repo, how do the edits reach the organization?**

Push your changes to the connected repository, go to Organization settings > Plugins & skills (Team and Enterprise plans), open the "Marketplaces" tab, find the marketplace and click "Update." The sync brings the plugins in line with the repository's current state. Each changed plugin is saved as a new version, and earlier versions stay in its version history. If an owner has enabled "Sync automatically," a sync also runs whenever a pull request is merged into the repository's default branch. A direct push to that branch triggers one as well, once the repository's webhook is set up.